**Q: New business, seven customers. What does lead-finder do with that?**

Seven falls under the threshold of about ten customers, and below it the lead-finder skill in Anthropic's Small Business plugin tells Claude to say that there is no statistical pattern yet. The Ideal Customer Profile, the description of the best customers that normally comes from comparing the top and bottom 25% of paying customers, is then built from the owner's judgment instead. The skill's reference guide adds a firm instruction for this case: "Do not dress up a hunch as analysis." You still get a profile, along with a plain statement that your customer data does not yet show a pattern.